**I figured Claude rewrites the company background from scratch when it assembles the final report in the initiating-coverage skill. Isn't that where most of the writing goes?**

No, that material is reused. The quality checklist in Task 5 of the initiating-coverage skill, from Anthropic's equity-research plugin, marks content reuse as critical. The Company 101 sections on pages 6-17 are copied from the Task 1 company research document almost verbatim, with only formatting changes. New writing effort goes to the quantitative sections: financial analysis, projections and scenarios. A report whose Task 1 content has been rewritten fails that checklist item and has to be fixed before delivery.